About 75% agreement with trained human graders was the result when Claude proposed severity grades for 20 real community feedback cases. Each case was graded using the team's standard guidance, and the output was set against the original human grade. The comparison was a controlled test carried out by a member of the CARM team, CARM being the Community Accountability Reporting Mechanism of the humanitarian organization Prosper Global.